`managedMcpServers` lets an administrator provide remote MCP servers to every Claude Code user through managed settings, starting with v2.1.259. Two places in the Claude Desktop app fall outside its reach. Claude Code doesn't read the key in Cowork sessions, and it doesn't read it in the Code tab when the app is on a third-party deployment. People working in either place go without the provided servers.